A production planner spots an outdated export refresh time in the formatted view on her company's private setup page and is about to type over it. With the Claude for Manufacturing plugin, that view is the wrong place for the fix. The plant setup file and the plant rates file are authoritative. Each of the two private pages, `Plant setup: <company>` and `Plant rates: <company>`, carries its file byte for byte along with a readable view. The readable view is rebuilt by `plant_setup.py render` and is never edited by hand. Her correction belongs in the underlying setup file at `profile_path`, which is what every skill reads at run time, and the view is then regenerated from that file with `plant_setup.py render`.